**`console.serve`**

`console.serve` is a setting of the self-hosted Claude Managed Agents server that determines whether the server serves the console on your server. Its default is `true`, so the console is served unless the value is changed. The matching environment variable is `CMA_CONSOLE__SERVE`. In the settings file, the key goes in `compose.config.yaml` on Docker Compose, or in the `server.config` value of the server Helm chart on Kubernetes.